The Claude Team plan for scientists offers discounted Claude Team pricing to academic and non-profit research groups, and that pricing can be applied to a Claude Team plan that a group already has. Two conditions apply. The existing Team plan must be one that you manage, and you must already have been verified as eligible for the discounted plan. Eligibility belongs to principal investigators or equivalent at accredited universities and nonprofit research institutes working in the natural sciences, mathematics, computer science, engineering, and related fields.